M&A Activity is the "signature section" of S&P Global's Investment Banking / M&A tear sheet, per the tear-sheet skill in anthropics/financial-services. Its table headers take the Accent color `#2E75B6` as fill, with white bold text, and this is the only departure from the standard header color `#D6E4F0`. The same formatting notes give Business Overview and Segment Breakdown the most visual weight. Business Relationships gets 6pt between relationship groups and full descriptors on each entry when space permits.